**`agents.update` has no approval workflow (Claude Managed Agents)**

`agents.update`, the Claude Managed Agents call that creates a new version of an agent's prompt, has no built-in approval workflow. Any API key in the workspace can call it. The effect on traffic depends on how callers create sessions. Those that pass the bare agent ID to `sessions.create` get the latest version, so they begin using the new prompt on their very next session. Those that pin an explicit version number keep running that version until the pin changes. An unreviewed update is acceptable in a demo but is not how production should be run.